`./bin` is an example of a relative path that must change in your own Compose files when you upgrade self-hosted Claude Managed Agents from 0.15.0 or earlier on Docker Compose. It becomes `../bin`, because the new release keeps its Compose files one level down in `compose`. In those same added files, rename the server's service from `cma-onprem` to `cma-server`. Make the edits in the new release's files.